**Q: Seedance 2.0 R2V seems to put captions on my videos by itself. I assume those are reliable enough to ship?**

They aren't. The QuickDesign skill says that when a prompt has quoted speech, Seedance 2.0 Reference-to-Video burns captions into the pixels, and those captions are hallucinated: partial sentences, paraphrased words and wrong timing. The skill's rule is to always include `No subtitles or on-screen text.` in the prompt. If you do want captions, add them after generation with `quickdesign video subtitle`, which uses a dedicated endpoint that runs real ASR (automatic speech recognition) on the video.